Monday morning greets Luis with a red test suite in his mobile app's repository. He starts drafting a long instruction list for Claude Code: which command to run first, which files to open, what to check afterward.

The list isn't needed. In Claude Code, Claude chooses which tools to use based on the prompt and on what it learns along the way. Tools are its means of acting, such as running commands or editing files. Luis can simply type "fix the failing tests," and Claude might:

1. Run the test suite to see what's failing.
2. Read the error output.
3. Search for the relevant source files.
4. Read those files to understand the code.
5. Edit the files to fix the issue.
6. Run the tests again to verify.

The sequence isn't fixed, since each tool use gives Claude information that shapes the next step.